**Q: To get the archived files for one Zoom meeting, I call `/meetings/{meetingId}/archive_files`, correct?**

That is the wrong path. The Zoom Meetings API inventory in the partner-built Zoom plugin (anthropics/knowledge-work-plugins) puts a meeting's archived files under `/past_meetings`, keyed by the meeting UUID:

```
GET    /past_meetings/{meetingUUID}/archive_files
DELETE /past_meetings/{meetingUUID}/archive_files
```

GET fetches the meeting's archived files with operation ID `getArchivedFiles`, and DELETE removes them with `deleteArchivedFiles`. The Archiving tag does have one endpoint that takes `meetingId`: `GET /meetings/{meetingId}/jointoken/local_archiving`. It returns a meeting's archive token for local archiving, and its operation ID is `meetingLocalArchivingArchiveToken`.